**PHP can't find `RefusalFallbackMiddleware`. I guessed `Anthropic\Messages`, since `ThinkingBlock` comes from there. Wrong place?**

Yes, the namespace is a different one. Both client-side refusal fallback classes in Anthropic's PHP SDK are in `Anthropic\Lib\Middleware`:

```php
use Anthropic\Lib\Middleware\RefusalFallbackMiddleware;
use Anthropic\Lib\Middleware\BetaFallbackState;
```

You'll want both imports. `RefusalFallbackMiddleware` goes on the client so that the SDK retries refused `->beta->messages` calls to Claude on providers that lack server-side fallback support. `BetaFallbackState` is created once per conversation and passed as `requestOptions: ['fallbackState' => $state]`. If the client is `MantleClient` (Amazon Bedrock) or `Foundry\Client` (Microsoft Foundry), the retry is written by hand.